**Four to confirm, two to refute**

Two independent objections to a proof count as a real signal, whereas a single unreliable verifier should not be able to sink a correct argument. That reasoning leads to uneven voting thresholds: refutation needs 2 verdicts of HOLE FOUND, and confirmation needs 4 verdicts of HOLDS, from at most 5 fresh verifier agents. The vote is held on the best solution after ranking by verdict and verifier confidence. The rule and its rationale come from step 5 of Anthropic's math-olympiad skill.